**Q: What endpoint does Claude Desktop call for Microsoft Foundry? We route traffic through our own proxy, so I assume I can skip the resource name.**

You can't skip it. Claude Desktop on 3P (third-party) constructs the Microsoft Foundry endpoint from the name of the Foundry resource that you create in the Azure portal:

```
<resource-name>.services.ai.azure.com
```

Record the resource name when you create the resource in your subscription. The app can also reach Microsoft Foundry through a gateway or proxy that your organization operates, but the resource name is still required in that case.